**Five misconceptions about workload authorization grants**

Workload authorization grants (beta) let a self-hosted Claude Managed Agents server get OAuth access tokens for agents that call protected MCP servers. These beliefs lead to unsafe setups.

**"The grant represents the user who started the session."** It identifies the agent. The server signs the grant, a short-lived JSON Web Token (JWT), and trades it at the authorization server that guards the MCP server.

**"The scope our developers pick is the access limit."** By default, every caller with a role on your server can create agents and vaults, and so can choose a scope. The real limit is set at the authorization server, and a rule there that is wider than one agent admits other agents.

**"Listing a URL under `urls` confines MCP traffic to that URL."** The `urls` setting in `agent_identity.wag.authorization_servers` does not limit where MCP requests go. A person who can save an agent or start a session can make your server send them to any path on the allowed hosts and ports. Never allow a port where a service trusts requests from your network.

**"A host entry with no port is harmless shorthand."** In `mcp.allowed_hostnames`, it opens every port, so name each port in use. The entry that leaves the port out is the one under `mcp.private_hostnames`, where you also list a new private host if you control its DNS records. The file may not even be the list in force: `CMA_MCP__ALLOWED_HOSTNAMES` overrides it when set, including when empty, and must be changed too.

**"Staging and production can share a signing key, and grants expire quickly anyway."** Each deployment needs an issuer and signing key that no other deployment uses. The holder of that key can sign as any agent, and a leaked key keeps working until every authorization server drops it.